**Q: Which part of the wait does a message thread shorten? I'm new to the Claude API and our long chats feel slow to start answering.**

It moves time to first token (TTFT) as your client sees it, on every call after a conversation's first. Without a thread, each call uploads the whole conversation, and the Claude API handles all of it again before the model starts. With a message thread, the later calls send only their new messages, so the repeated upload drops out of the wait.

The first call of a conversation gains nothing. How many seconds the later calls save depends on your workload and your network, so time it on your own conversations.